**How far a Google Cloud customer goes on their own**

Only the Google Cloud steps belong to the customer. Your organization handles the remainder of the setup and is also where the customer brings any failure. So that they can do their part for an Enterprise Frontier Safeguards (EFS) bucket on Google Cloud Storage, hand them three things: the Cloud Storage setup steps, the Terraform file, and a pair of commands that include their user profile ID. Those are the two `terraform` commands found in the Claude Console.